On both the Claude API and Claude Platform on AWS, Claude Managed Agents has beta status. Two data retention points come with it. A session's transcript remains stored until you remove it, since sessions are stateful resources. Zero Data Retention (ZDR) eligibility is absent too, unless you run self-hosted Managed Agents under Legacy ZDR. The beta header that identifies the feature is `managed-agents-2026-04-01`.